**Q: Is there a catch to Hosted on Azure for Claude in Microsoft Foundry? It looks like the obvious pick for our support chatbot.**

It probably is the right pick, since Hosted on Azure is the recommended hosting option for most workloads. It also gives you both deployment types, Global Standard and US Data Zone Standard. The catch is the model list: only some Opus, Sonnet, and Haiku models are available with Azure hosting, not every Claude model in Microsoft Foundry. Before you commit, confirm that the specific model your chatbot needs is among them. If it isn't, or if you depend on a feature that is available only when hosted on Anthropic, you need the other hosting option, Hosted on Anthropic.